**Q: I bought Claude on my Android phone. Who handles a refund, and what should I have ready?**

Contact Claude's Support team. What they need depends on the state of the subscription you purchased on Claude for Android. If it is active, Support has to check your eligibility before helping with a refund, so include any relevant details in your first message. If it is inactive, give them either the email address associated with your Google Play account or your GPA order number, so they can review the charge and your eligibility. The GPA order number is on your Google Play receipt and has the format `GPA.xxxx-xxxx-xxxx-xxxxx`.